**Diagnosis reference: `pattern=tool_results_rewritten`**

When the Claude API's preserved thinking diagnosis gives `tool_results_rewritten`, with kind `blocks_modified`, the content of an old `tool_result` was trimmed or cleared after it had already been sent. A replayed `thinking` block verifies only if the conversation before it is unchanged, so that trim counts as an edit. Bound each tool output before its first send. Leave later clearing to server-side context editing (`clear_tool_uses_20250919`, beta `context-management-2025-06-27`). A prune on the client is acceptable only at a declared boundary, computed as a pure function of the growing history.